Claude Opus 5.5, set to Medium effort, was tested in an Anthropic demo about a hypothetical retail company whose revenue growth had slowed over the past year. An analyst's folder held spreadsheets of sales by store, PDFs from the latest leadership off-site, and other files. The prompt asked Claude to test each of leadership's four theories against the data and say which ones held up. It did not tell Claude to think hard or say which file to check for which theory. It stated the goal and the final output and left the approach to Claude.